Claude Code, claude.ai, Claude Managed Agents, and the Claude Agent SDK build Claude API requests on the developer's behalf. If one of them builds your requests, the prefix check 400 error on Claude Fable 5.2 and Claude Mythos 5.2 changes nothing for you. The prefix check is the API's test of whether anything before a thinking block has changed since the model produced it.